The tests have passed, and a coffee-subscription service's developer must now report that to Claude. Earlier, her Python loop answered the same call with a `tool_result` marked `"status": "running"`. Her draft generates a fresh ID for the report and adds a status word of her own invention.

Anthropic's Python example for async tools on the Claude Messages API does neither. When a background call succeeds, its final result is a `tool_result` with three keys. The `tool_use_id` is the one that the running result already used, which ties both results to the same call. The `content` is the value that the background work returned, and there is no `status` key:

```python
results.append(
    {
        "type": "tool_result",
        "tool_use_id": tool_use_id,
        "content": future.result(),
    }
)
```

Here `future` is the finished `concurrent.futures` future. This shape is for success only. If the work raised an error, the example sends `"status": "failed"` instead.